**`budget_tokens`: a three-stage status guide**

`budget_tokens` is the token budget inside the Claude API `thinking` object, and its standing depends on the model that receives it.

- In use: older models enable extended thinking with it.
- Deprecated: Opus 4.6 and Sonnet 4.6.
- Removed: Fable / Mythos 5/5.1/5.2, Opus 4.7+ and Sonnet 5+, where sending it returns a 400.

Claude Haiku 5.5 returns a 400 for `budget_tokens` too, as adaptive thinking is the only mode it supports.